**Can I use 409 on the Claude Tag API as optimistic locking? I read, modify and write, and expect a 409 if someone edited in between.**

No. A change that finishes between your read and your write doesn't cause a `409`, so the status won't detect that kind of edit.

In the Claude Tag API (beta, Claude Enterprise organizations only), a `409` with no error code is narrower: something else changed or removed the resource while your request was running. To recover, read the resource again, and resend your change only if you still need it.

If the `409` does carry a value in `error.details.error_code`, look up that code instead, because it identifies the specific cause.